After deep-dive discovery sessions with subject matter experts and engineers, an agent team following Anthropic's forward deployed engineering playbook captures its findings in one document. It records the business problem and impact, the current-state workflow, and the proposed scope of the agent, then guardrails and human review, evaluation and success criteria, security and governance, and finally roles, risks, and timeline. Similar in kind to a product requirement document, it is called the Agent Requirement Document, or ARD.